A logistics company runs Claude in its dispatch team's Slack channels, and a script adds every internal plugin to one shared configuration. One morning the list reaches 230 different IDs, one of them new, and the update fails.

The script has hit a limit of the Claude Tag API, which is in beta for Claude Enterprise organizations only. The shared configuration is a Bundle, and its plugins are in `plugin_ids`. A request that adds a plugin can hold at most 200 distinct IDs. Anything larger returns `400` with `plugin_limit_exceeded`.

The check applies only when something is added. A list longer than 200 can still be sent back unchanged or shortened. To get the new plugin in, the script must send no more than 200 distinct IDs. Update Bundle Plugins removes every plugin left out of the request, so the team should choose the dropped ones deliberately.